Two moments tend to signal the next step for someone tailoring Claude Cowork. Having run an identical task a few times is the usual point for writing a skill, which stores the process as reusable instructions. A teammate asking how to match the setup is the usual point for sharing it. Before either of these, most people have started by linking their tools and setting standing rules, using connectors and Instructions.